**I've been looking at the Rome2Rio plugin for Claude. My guess is that it only finds flights for big international trips. Have I got that right?**

No, its scope is wider in both distance and transport. According to its Claude marketplace listing, the Rome2Rio plugin takes questions about any trip, "from local routes to global journeys", so a short hop is as valid a request as a journey across the world. The listing says you instantly see ways to get there by train, bus, ferry, car or flight, and also by combinations of these modes, all gathered in one place. It adds that a map makes it easy to view the travel options and compare them.